A developer turning the Compliance API on or off can send a plain string, `"enabled"` or `"disabled"`, instead of an object with a `type` field. Code that reads the reply should still expect an object, because whichever input style is used, the answer comes back as `{"type": "enabled"}` or `{"type": "disabled"}`. This applies to the `state` parameter of `POST /v1/organizations/compliance_settings`, the Update Compliance Settings endpoint in the beta part of the Claude API reference.

```json
{"state": "disabled"}
```